Claude's browser use tool, the client toolset for reading and interacting with webpages, is marked Eligible for zero data retention (ZDR). That eligibility comes with restrictions that apply to Covered Models. The tool works on the client side: your application's own browser automation executes each call that Claude makes. Anthropic does not run the browser actions, and it does not retain page content beyond standard API handling.